**Sonnet and Haiku IDs for Claude Models on Google Cloud (Anthropic managed)? Populating a dropdown.**

Your dropdown needs six entries, four Sonnet and two Haiku.

Sonnet:
- Claude Sonnet 5.6: `claude-sonnet-5-6`
- Claude Sonnet 5.5: `claude-sonnet-5-5`
- Claude Sonnet 5: `claude-sonnet-5`
- Claude Sonnet 4.6: `claude-sonnet-4-6`

Haiku:
- Claude Haiku 5.5: `claude-haiku-5-5`
- Claude Haiku 4.5: `claude-haiku-4-5-20251001`

Copy the IDs rather than generating them from display names, because Claude Haiku 4.5 is listed with the suffix `-20251001` while the other five have no suffix. All six match the Claude API's model IDs. If someone selects a model that your Anthropic organization can't access, the request comes back with a 404 `not_found_error`.